**Canva access and tiers in the canva-creator skill**

The canva-creator skill belongs to Anthropic's small-business plugin, kept in the GitHub repository anthropics/knowledge-work-plugins. It includes a reference for the Canva Connect API. Requests go to the base URL `https://api.canva.com/rest/v1` and authenticate with a Bearer token obtained through OAuth 2.0. The reference lists five scopes as needed: `design:content:read`, `design:content:write`, `asset:read`, `asset:write` and `brandtemplate:content:read`, the last of which is Enterprise only.

What Claude can do with that token depends on the account's Canva tier. According to the reference, Free, Pro, Teams and Enterprise accounts can all create designs and list their own designs. Uploading user assets requires Pro, Teams or Enterprise. Three features are reserved for Enterprise: reading brand templates, autofilling them, and uploading assets to the brand kit.

The tier therefore determines how the skill finds a starting design. An Enterprise account lists its organization's brand templates:

```
GET /brand-templates?query={keyword}&ownership=organization
```

The results are filtered by whether `title` contains an asset-type keyword, for example "square post", "story" or "email header". Four response fields matter: `id`, which is passed to autofill; `title`, the human-readable name; `thumbnail.url`, a preview image; and `dataset[].label`, the labels of the fields that autofill can populate, such as "Headline" or "ProductName".

Pro and Teams accounts have no direct "copy template" endpoint, the reference says. For them, Claude searches existing designs by name:

```
GET /designs?ownership=any&query={template name}
```

It shows the user the top 3 matches and gets confirmation. It then calls `POST /designs` with `asset_type` to create a blank design of the right dimensions, and describes what the user needs to update manually in Canva.